# How to allow a domain in a shared Claude Code cloud environment under the unified HIPAA configuration

A cloud environment holds the network settings for Claude Code cloud sessions, and a shared environment is one that an Owner creates for the organization. When the unified HIPAA configuration is applied, domains allowed for members' personal environments don't carry over to a shared environment. An Owner has to allow them in that shared environment itself.

**Steps for the Owner**

1. Go to the **Cloud environments** page in admin settings (claude.ai/admin-settings) and open the shared environment for editing.
2. Under **Network access**, select **Limited**. Don't change the **Allow network egress** toggle at **Organization settings > Capabilities**; it stays as it is.
3. Fill in one or both of the fields that appear under **Limited**:
   - **Allow package managers** opens the npm, Yarn, PyPI, and crates.io registries plus a few other hosts, such as Ubuntu's package archives and `raw.githubusercontent.com`. Under this configuration it does not open the whole default allowlist.
   - **Allowed domains** takes every other host by its exact name, for example:

   ```text
   registry.example.com
   ```
4. Save the environment, and accept the notice if one appears.

Step 4 applies even when every field already had the right value. Until an Owner saves the environment with the unified HIPAA configuration applied, sessions receive none of its domains.

**Step for the developer**

Once the Owner has saved, start a new session in the shared environment.

This procedure changes one shared environment. The domains are allowed for sessions that run in the environment that the Owner edited.